**We have a private offer for Claude Opus 5.6 on Google Cloud. Is the setup for data sharing the same as everyone else's?**

One step differs. On Claude Models on Google Cloud (Google managed), every project begins in Model Garden by consenting to the Advanced AI Safety Addendum.

The second step normally happens on the Claude Opus 5.6 model card: click **Enable**, answer the questions, and accept the terms. With a private offer, you accept the offer in Cloud Marketplace instead and then enable the model's location with the `enableModel` API.

A third step remains either way, a `setPublisherModelConfig` request for each location you use. Data sharing gives Anthropic access to your prompts to Claude Opus 5.6 and its responses, so leave it off and contact your account team if you need zero data retention.